On call for a ticketing company, Ingrid learns that the `/.well-known/` routes of their MCP server went down just after a teammate edited the sign-in settings. She expects a flood of broken Claude connections, but none arrives, and the edit hasn't taken effect either.

Both observations follow from how Claude refreshes its cache of OAuth discovery documents, meaning the protected resource metadata and the authorization-server metadata. The refresh is lazy. Once the staleness window of about five minutes (the default) has elapsed, the first authorization that successfully re-runs discovery picks up the new value, which then propagates to everyone.

If a refresh fails, Claude serves the stale entry and tries again on a later request. An unreachable discovery endpoint therefore doesn't immediately break existing connections. It only delays the change. Ingrid's task is to restore the routes, after which a later authorization will fetch the edited values.